# Reference: three ways an eagerly streamed tool input can be broken (Anthropic Python SDK)

Eager input streaming sends a tool's arguments to the client as Claude generates them. It is enabled with `eager_input_streaming` on a tool, and once it is on, the server stops validating that tool's input. The `anthropic` Python SDK then assembles the arguments with a tolerant JSON parser. A bad input shows up in one of three ways, and only one of them raises an exception.

| What went wrong | What the SDK does | What your code does |
|---|---|---|
| The input was truncated | Returns a partial object | Checks `stop_reason == "max_tokens"` |
| The JSON is malformed | Can return a silently truncated object | Validates the parsed input before running the tool |
| The JSON cannot be parsed at all | Raises `ValueError` | Catches it around stream iteration |

**Where the exception appears in a manual loop.** With `client.messages.stream(...)`, the `ValueError` comes from the stream iterator. A `try` block placed around the final-message read alone misses it, so the guard has to enclose the stream:

```python
try:
    with client.messages.stream(
        model="claude-opus-5-6",
        max_tokens=64000,
        tools=tools,
        messages=messages,
    ) as stream:
        for event in stream:
            ...
        response = stream.get_final_message()
except ValueError:
    ...  # re-issue the turn a bounded number of times
```

**Where it appears with the tool runner.** The beta runner, `client.beta.messages.tool_runner(...)` with `stream=True`, never passes unparseable input to your function. Its `ValueError` surfaces while you iterate the stream for the current turn, so the guard goes around the `for ... in runner` loop.